**Five dollars is `"500"`**

A $5 limit on a Claude Managed Agents (beta) session is written `"500"`, and `"5"` would mean five cents, because the unit is whole US cents and the type is a string. Decide on the limit before you create the session: there is no adding a budget later to a session that began with none. Removing an existing cap is also final for that session, as a replacement cannot be set. The field that takes the cents value is the budget's `max_list_cost.amount`.